An admin who wants users to import only from named claude.ai organizations, and never from a personal account, can enforce that in Claude Desktop on 3P (Claude Desktop on a third-party provider) on version 2.26454.0 or later. The restriction has side effects: signing in becomes the only import route, so users lose both file import and import of earlier local sessions. Earlier third-party sessions that are imported automatically are left untouched by it. The feature is the organization allowlist, configured with `allowedOrganizationUuids` under `claudeAiImport`.